**Q: I like what I get from Claude Fable 5.2, but I spend a lot of time watching the text come out. Someone mentioned a quicker option that makes it up to two and a half times faster. Is that right?**

Yes, that figure is right. The option is called Fast mode, and Anthropic made it available for Claude Fable 5.2 on November 9, 2026. It speeds up the model's output by as much as 2.5 times. That number is an upper limit, so it describes the most you can gain and is not a promise for every response. Anthropic offers Fast mode for the situation you describe: you want Claude Fable 5.2 performance and you also want more speed.